**A scroll that went wrong: how Claude finds out**

Your application runs every call from Claude Platform's computer use tool in an environment you control, so reporting a breakdown is its job too. Say a `scroll` request from Claude Opus 5.5, using `computer_toolset_20260801`, fails inside your executor. Send back a short account of the failure in a `tool_result` block and flag it with `is_error: true`. Label the block with `"toolset_name": "computer"`, exactly as you would after a scroll that worked.

```json
{
  "type": "tool_result",
  "tool_use_id": "toolu_01Yc5h8UmZ2xNv4qA7bP9fRd",
  "toolset_name": "computer",
  "content": "Error: The scroll action failed to run.",
  "is_error": true
}
```